**Only selected roles** mode in Claude Enterprise Inference hooks has three gaps to plan around. Requests that have no member behind them, including API key requests and Claude Tag conversations in Slack, skip the AI security server. If no member set to **Custom roles** is assigned a selected role, no member gets inspected. And a custom role whose **Capability access** is **All generally available** or **All capabilities** is covered only when you select it, the same as any other role.